**How a vendor review memo is laid out**

A lawyer reading the memo first sees the work-product header, the review date, the contract value and term, and the company's role as Customer. The Bottom line comes next, then a Deal-breaker check marked ✅ Clear or ⛔ Present. Issues by severity run from Critical down to Low, followed by Favorable terms, Missing provisions and Approval routing. On request, a Redline package at the end gathers markup-ready language for every proposed change. This layout is the template in the `vendor-agreement-review` skill of the commercial-legal plugin in Anthropic's claude-for-legal repository.